Claude's interactive charts, diagrams and visualizations, which Anthropic introduced in beta on March 12, 2026, appear in-line in the conversation rather than in a side panel. They are also temporary. According to Anthropic, these visuals change or disappear as the conversation evolves, unlike artifacts, the permanent tools and documents that Claude creates for sharing or downloading.